An application that drives a Claude Managed Agents session from PHP has three recurring jobs: following what happens now, looking back at what already happened, and putting something into the session. The Claude PHP SDK assigns one method to each job. Following live activity is `streamStream($session->id, ...)`, looking back is `list($session->id)`, and posting is `send($session->id, events: [...])`, which carries events such as custom tool results. All three are methods of the beta object `$client->beta->sessions->events`. Posting a user message looks like this:

```php
$client->beta->sessions->events->send(
    $session->id,
    events: [
        [
            'type' => 'user.message',
            'content' => [['type' => 'text', 'text' => 'Review the auth module']],
        ],
    ],
);
```